**Q: We key our user table on `sub` and hold refresh tokens for people who signed in with Claude. If we change the signing algorithm, do we have to migrate IDs or force everyone to log in again?**

Switching doesn't touch either of those. When you change the **ID token signing algorithm** for a Sign in with Claude app (in beta) in the Claude Console, the `sub` value stays the same and refresh tokens are not revoked. What changes is the signature on ID tokens, and that applies to refreshes as well as new sign-ins. Make sure the code that verifies ID tokens after a refresh handles the new algorithm too. A switch to RS256 takes effect within 2 minutes, and either algorithm might appear until then.